# Worked example: following one account migration through the Compliance API feed

When a personal Claude account migrates into an organization, `GET /v1/compliance/activities` can return three activity types. `account_migration_started` means the account's data, including conversations, projects and files, is being moved from the member's personal account into the organization. `account_migration_completed` means the migrated data is now part of the organization. `account_migration_failed` means the migration did not complete.

Suppose the feed contains these two records, shown with illustrative values and with several fields, including `actor`, trimmed:

```json
[
  {
    "type": "account_migration_started",
    "account_migration_id": "amig_...",
    "migrated_user_email": "dana@example.com",
    "migrated_user_id": "user_..."
  },
  {
    "type": "account_migration_completed",
    "account_migration_id": "amig_...",
    "migrated_user_email": null,
    "migrated_user_id": null
  }
]
```

1. **Pair the records.** The `account_migration_id` on the start activity is repeated on the completed or failed activity that closes the migration, when one is recorded. If the two IDs above are equal, they describe one migration.
2. **Identify the person.** The start record always has `migrated_user_email` and `migrated_user_id`. The completed and failed records fill them in only when known, so here the user comes from the start record.
3. **Read the shared fields.** Full records also have `actor`, which is required, and the optional `id` (such as `activity_abcd1234`), `created_at` (a date-time), `organization_id` and `organization_uuid`. The UUID is null for activities not tied to an organization, such as login and logout events or Compliance API calls.

Two cases break simple pairing. A failed migration may have no recorded start, and a retry after a failure is a new migration under its own ID.